Creating something new from Claude, such as an objective or a portfolio item, corresponds to the tools `create_objective` and `create_portfolio_item`. Two kinds of request have separate tools, `create_customer_request` and `create_solution_request`. The remaining pair is `create_capability` and `create_entity_comment`. These six make up the full set of create tools listed for the Dragonboat plugin in the Claude marketplace.